**`region:` on a Claude apps gateway `bedrock` upstream**

`region:` sets the API endpoint region for an Amazon Bedrock upstream in the Claude apps gateway's `gateway.yaml`, for example `region: us-east-1`. Cross-region inference profiles route across the geo, meaning US, EU, or APAC. For non-US regions, AWS GovCloud (US) regions, or provisioned-throughput ARNs, also add a `models:` block, the admin-curated model list, with the right per-upstream IDs.